**Q: I already loop over the environment poller in the Anthropic Python SDK. Can I feed each claimed item to the worker's `handle_item`, and is there a catch?**

You can, with two adjustments. Run the poller, which claims work items from a managed agent's self-hosted environment, with `auto_stop=False`, because `handle_item` stops the item itself. Then pass the values explicitly, since you hold the `work` object and don't need them read from environment variables:

```python
async for work in client.beta.environments.work.poller(
    environment_id=..., environment_key=environment_key, auto_stop=False,
):
    if work.data.type != "session":
        continue
    await client.beta.environments.work.worker(workdir="/workspace", tools=tools).handle_item(
        work_id=work.id,
        environment_id=work.environment_id,
        session_id=work.data.id,
        environment_key=environment_key,
        work_secret=work.secret,
    )
```

Note that the session ID comes from `work.data.id`, while `work.id` is the work ID. Both the poller and the worker are beta and async only.